Outage-free rotation of a Compliance Access Key or Console Admin API key keeps the Claude Compliance API reachable throughout the swap. It runs in this order:

1. Create a replacement with the same scopes.
2. Point the integration at the replacement.
3. Verify that its calls succeed.
4. Delete the old key.

The deletion comes last because it applies from the very next request, and there is no grace period to cover an integration that is still using the old secret.